A reviewer leaves a comment on a pull request for a crossword clue generator: "Bump this one notch to the top setting, it can't cost much more." The author wants evidence before merging.

That notch is the move from `xhigh` to `max` effort, the Claude Platform setting for how many tokens Claude spends on a response, and it can be large. In Anthropic's example sweep, three runs on Claude Opus 5.5, `max` used about 5–10 times the output tokens of `xhigh`: 3,352–6,835 against 655–722. Those counts depend on the prompt and the model.

The guidance is to use `max` only where a gain has been measured. The author can send real clue requests with `output_config={"effort": "xhigh"}` and `output_config={"effort": "max"}` in the Claude Messages API, read the clues and compare average tokens. Both levels must be supported by the model, since not every model has them.